**Two places where people can sign in to a connector with their Claude account**

A developer whose remote MCP connector has a Verified listing can let Claude users sign up and sign back in with their Claude account; this sign-in option is in beta. Two pages on the authorization server are involved, and only one is mandatory. The ordinary login page has to offer the option. A separate page for requests that arrive with `idp_hint=claude` is left to the developer's choice. What each of these pages shows is the Claude button.